Enterprise Frontier Safeguards (EFS), a beta Zero Data Retention offering for Claude, allows several Anthropic organizations to keep their customer-owned storage in one AWS account. The sharing applies to the account and stops short of the bucket. Each organization needs a bucket of its own with its own KMS key, and using a bucket ties that bucket to one organization.